Leaving out the `mid-conversation-output-config-2026-07-01` beta, or picking a Claude model without per-message effort support on `bedrock-runtime`, can make an Amazon Bedrock InvokeModel request fail when one of its `role: "system"` messages sets `output_config.effort`. Either omission is enough. The failure arrives with status 400 and points to the system message by its index in the `messages` array, written here as `N`: `messages.N.output_config: Extra inputs are not permitted`.